# Timeline of one compaction in a tool-using inventory agent

The agent below runs in Python on `claude-opus-5-6` and has a stock-lookup tool. It uses on-demand compaction, the Claude API beta that returns a signed summary (a `compaction` block) in place of a reply. All its calls go through `client.beta.messages.create` with `betas=["compact-2026-09-04"]`.

**Step 1: the agent waits.** The history has grown large, but the last `assistant` turn ends in a tool call. Compacting now would be rejected, so the tool results go out first.

**Step 2: the first attempt.** The agent sends `compaction={"type": "summarize"}` with the model, `system` and tools of its normal turns. Matching matters, because on a model with preserved thinking a mismatch invalidates thinking in kept turns. This time `summary.stop_reason` is not `"compaction"`, so the history is left as it was until one more turn completes.

**Step 3: the retry overlaps a turn.** While the API writes the second summary, another exchange is recorded. It is absent from the summary and must survive the swap:

```python
if summary.stop_reason == "compaction":
    later = history[sent_count:]  # sent_count: messages in the compaction request
    history = [{"role": "assistant", "content": summary.content}] + later
```

With no overlap, `later` is empty and the history is the returned message alone. If `later` opens with an assistant reply to the last summarized `user` message, two `assistant` messages end up adjacent, which is allowed. Compaction in the background is built on keeping such turns unchanged after the block.

**Step 4: every request afterward.** The block stays in front. Dropping it may raise no error, but Claude would work without the summary. On models with preserved thinking, thinking since the swap would be invalidated, as would earlier thinking unless the whole history were resent.